A token provider is a function or token source that returns an access token to the SDK client for Claude Models on Google Cloud (Anthropic managed). Python names the option `token_provider`:

```python
from anthropic import AnthropicGoogleCloud

# get_token is your function that returns an access token
client = AnthropicGoogleCloud(token_provider=get_token)
```

Other names are `bearerTokenProvider` (TypeScript), `GoogleCloudClientOptions.TokenProvider` (C#), `TokenSource` (Go), `.bearerTokenSupplier()` (Java), `tokenProvider` (PHP), and `Auth::token_provider()` (Rust). The client asks for a token on every request, leaving caching and refreshing to you. Go is the exception: its client takes an `oauth2.TokenSource` and caches the token until it expires.